**What should I grep for when a risk detection alert that was definitely due never reached anyone? Self-hosted Managed Agents on Docker Compose.**

Search the server log for two strings: `risk detection email` and `refused some addresses`. Do it before any restart. On Docker Compose, this command prints the log to search:

```bash
docker compose logs migrate cma-server
```

Alongside the log search, send a test email from the server.

It's worth confirming that the email really was due. A self-hosted Claude Managed Agents server emails about flagged sessions only when a daily check finds new high-risk ones, and a check that fails or reaches the spend limit sends nothing.